The `ExtraHeaders` property of `ClientOptions` attaches headers to every request that an `AnthropicClient` sends to the Claude API. In Anthropic's C# SDK it is filled with a `Dictionary<string, string>`, and the options object is handed to the client's constructor. The program below imports `Anthropic.Core` alongside `Anthropic` and sets `anthropic-workspace-id`.

```csharp
using System.Collections.Generic;
using Anthropic;
using Anthropic.Core;

AnthropicClient client = new(new ClientOptions
{
    ExtraHeaders = new Dictionary<string, string> { ["anthropic-workspace-id"] = "wrkspc_..." },
});
```